**The analyzer patched every failure I showed it, and those prompts now score far higher. Is that the figure to send my team lead?**

No. In the `/claude-api hillclimb` workflow, which improves a Claude-powered app against a fixed eval round by round, the analyzer's job is to read transcripts and propose changes. Fixing the particular cases in front of it is what it is designed to do, so a score taken on those same cases is overfit. Report a score from cases the analyzer never read. In the default train/test split, the analyzer opens only train transcripts. The test cases are scored every round but stay closed to it, and the result that counts is the test-set delta against your starting point.